The usage endpoint of the Usage and Cost Analytics API (beta) measures which user profile IDs Anthropic received, on the Claude API and on Claude Models on Google Cloud (Anthropic managed). Call it with `group_by[]=user_profile_id`, `limit=1000`, no `time_bucket_width`, and a short, recent range such as one day. Each user profile with usage gets a row, and one extra row with `user_profile_id` set to `null` covers usage that named no profile. Page through the whole report, then compare that row's `requests` with the total across all rows.